**We've built an MCP server for our legal research tool and it works. How do we actually get it into Claude for Legal?**

Submission goes through a pull request to Anthropic's anthropics/claude-for-legal repository, following the steps in its CONNECTORS.md file. First, publish your MCP server and document its tools, auth flow and data coverage. Next, open a PR that adds the server to the relevant plugin's `.mcp.json`, the file in each plugin directory that lists its connectors. The entry needs the URL, the auth method and a one-line description of what the server gives Claude. Include a note on which practice areas or plugins it is most useful for. The maintainers then test it against the plugin workflows.